**Porting Files API code from one Anthropic SDK to another**

A team rewriting a Python file-handling service in Go keeps the same split between regular Files API calls and calls to beta Files features, but the spelling changes. Regular calls move from `client.files` (also used by TypeScript and Ruby) to `client.Files` (also used by C#). Beta calls move from `client.beta.files` to `client.Beta.Files`. Java and Rust use method calls, `client.files()` and `client.beta().files()`. PHP uses `$client->files` and `$client->beta->files`, with beta classes in `Anthropic\Beta`. These two entry points are the SDK's stable namespace and beta namespace.